**The key in the environment variable keeps expiring**

A ferry operator's timetable agent works after each deploy and later stops. Its self-hosted Claude Managed Agents server reads a gateway credential from an environment variable, but the company's model gateway accepts only short-lived tokens.

The `oauth_exchange` credential supplier gets those tokens for the server. With `inference.provider` set to `gateway`, it replaces the `credentials` block:

```yaml
inference:
  credentials:
    supplier: oauth_exchange
    assertion:
      url: "https://app.example.com/assertion"
      auth: { type: mtls, cert_file: /etc/callback/client.pem, key_file: /etc/callback/client.key }
    exchange:
      token_url: "https://login.example.com/oauth2/token"
      grant_type: "urn:ietf:params:oauth:grant-type:jwt-bearer"
```

Each token takes two steps. The server calls `assertion.url`, an HTTP callback that the ferry operator must build, and receives an assertion: a signed statement, usually a JSON Web Token (JWT). It then presents the assertion at `exchange.token_url`, the company's OAuth token endpoint. The access token that comes back is what the gateway receives.